**Prefill and thinking in the Claude API**

Prefill means ending a Claude API request with a final `assistant` message. Claude 4.6 and later models reject such a request, and so does Claude Mythos Preview. On other models, such as Claude Opus 4.5 and Claude Haiku 4.5, the API serves the prefilled request but does so with thinking off, so the response includes no thinking.